**`disableAutoMode` and sessions moved to Sonnet 5 or 5.5 in Claude Code**

`disableAutoMode` is the Claude Code setting that, when set to `"disable"`, stops a behavior introduced in version 2.1.332. In that release, terminal and VS Code sessions moved to Sonnet 5 or Sonnet 5.5 on Bedrock Mantle (Amazon Bedrock's Mantle endpoint), Google Cloud's Agent Platform or Microsoft Foundry began starting in auto mode if no mode was set.